**How to submit a message batch and wait for it in TypeScript**

This recipe uses the TypeScript SDK, `@anthropic-ai/sdk`, to send requests through the Claude Message Batches API, which processes Messages API requests asynchronously.

**Step 1: create the batch.** Pass a `requests` array to `client.messages.batches.create`. Every entry needs a `custom_id`, a label you choose, and a `params` object containing Messages API parameters.

```typescript
import Anthropic from "@anthropic-ai/sdk";

const client = new Anthropic();

const messageBatch = await client.messages.batches.create({
  requests: [
    {
      custom_id: "request-1",
      params: {
        model: "claude-opus-5-6",
        max_tokens: 16000,
        messages: [
          { role: "user", content: "Summarize climate change impacts" },
        ],
      },
    },
  ],
});
```

The call returns a batch object. Keep its `id`, since later calls need it; its `processing_status` tells you where the batch stands.

**Step 2: poll until it ends.** Fetch the batch again with `retrieve`, and stop once `processing_status` equals `"ended"`. A 60-second pause between calls suits work on this timescale.

```typescript
let batch;
while (true) {
  batch = await client.messages.batches.retrieve(messageBatch.id);
  if (batch.processing_status === "ended") break;
  console.log(`processing: ${batch.request_counts.processing}`);
  await new Promise((resolve) => setTimeout(resolve, 60_000));
}
```

**Step 3: read the tally.** The `request_counts` field gives progress during the wait through `processing`, and the outcome afterwards through `succeeded` and `errored`.

```typescript
console.log(`Succeeded: ${batch.request_counts.succeeded}`);
console.log(`Errored: ${batch.request_counts.errored}`);
```

Expect the loop to exit within an hour for most batches, but run it somewhere that can tolerate the 24-hour maximum.